**Project roadmap: four milestones from demo to release for a Claude support chatbot**

**Milestone 1: a chat window you can type into.** Anthropic's customer support agent guide puts a Streamlit interface inside a `main()` function in `app.py`, invokes it under `if __name__ == "__main__":`, and launches it with `streamlit run app.py`. This is a test deployment. Since Streamlit is a Python framework, the interface is Python only, while the `ChatBot` class that talks to the Claude API is portable to any language.

**Milestone 2: a measured baseline.** A prompt that seems fine in a demo often still needs testing and optimization. Judge readiness systematically, using quantitative and qualitative methods together. Base a strong empirical evaluation on your defined success criteria, and use it to optimize the prompts.

**Milestone 3: context under control, if it has grown large.** Packing large amounts of static and dynamic context into the prompt can raise costs, slow responses and run into the context window limit. Retrieval Augmented Generation (RAG) answers this long context latency. Embedding models, Voyage AI by MongoDB's among them, convert your information into vectors, and each query retrieves what is relevant instead of carrying everything. Where context requirements are extensive, support systems using RAG have shown better accuracy, faster responses and lower API costs. Anthropic's RAG cookbook recipe walks through an example.

**Milestone 4: stronger input and output guardrails.** Work through seven steps: cut down hallucination, cross-check information, stay clear of contractual commitments, mitigate jailbreaks, leave competitors unmentioned, make output more consistent, and remove personally identifiable information (PII) unless it is explicitly required and authorized.